Jun's deployment pipeline can update any workload in the cluster, images are referenced by tag, and on-call developers routinely open shells inside pods. He wants to add the proxy for Claude's coding sessions alongside everything else.

That setup fails a condition for running the self-hosted Agent Proxy (public beta) for Claude Code in a Kubernetes pod: nothing else may change it. Its images must be pinned by digest. Apart from the cluster's own controllers and administrators, no workload, account or identity that one of them can obtain may change its workload, config, Secrets or service account. None of them may start or exec into pods in its namespace.

Jun must fix this, and confirm that nothing else reads the proxy's secrets, before any key goes into a Secret. Otherwise he uses a VM and keeps the Agent Proxy key out of that cluster.